Luis builds internal tools for a logistics firm and is ready to try out the shipping-label instructions he drafted with Claude. He wonders whether a separate testing command should handle the trial, and whether Claude will launch the runs and then halt.

The skill-creator skill (anthropics/claude-plugins-official) gives Claude two instructions on this. First, running and evaluating test cases is "one continuous sequence" and Claude should not stop partway through. The sequence moves from spawning the runs, to drafting assertions (objectively verifiable checks on the outputs) while they run, to capturing timing data as runs complete, and then to grading, aggregating and launching the viewer.

Second, Claude is told not to use `/skill-test` or any other testing skill for this work. Luis should expect the test of his skill to follow the skill-creator skill's own steps from start to finish.